**Q: I figured automatic retry after a refusal was a Fable-only thing. We run Sonnet and Haiku. Are we out of luck?**

Not necessarily, because support goes well beyond Fable. Client-side fallback, the beta Claude SDK middleware that resends a refused request to models you choose, supports twelve models across five families:

- Sonnet: `claude-sonnet-5-6`, `claude-sonnet-5-5`
- Haiku: `claude-haiku-5-5`
- Opus: `claude-opus-5-6`, `claude-opus-5-5`, `claude-opus-5`
- Fable: `claude-fable-5-2`, `claude-fable-5-1`, `claude-fable-5`
- Mythos: `claude-mythos-5-2`, `claude-mythos-5-1`, `claude-mythos-5`

Check your exact version against those IDs. If your traffic goes to `claude-sonnet-5-6`, `claude-sonnet-5-5` or `claude-haiku-5-5`, you're on a supported model. The feature runs on the Messages API through the SDK's beta Messages methods.